**Q: Just checking my understanding before I make my first Claude Code skill: the name at the top of SKILL.md should be the same as its folder, and the description is what people see in /help?**

That's correct on both points. According to the example-command skill in Anthropic's anthropics/claude-plugins-official repository, in the `skills/<name>/SKILL.md` layout the frontmatter field `name` is the skill identifier and matches the directory name, while `description` is the short description shown in /help. The example follows its own rule. It lives at `skills/example-command/SKILL.md` in the example-plugin, and the first two fields of its frontmatter, the YAML block opening the file, are:

```yaml
name: example-command
description: An example user-invoked skill that demonstrates frontmatter options and the skills/<name>/SKILL.md layout
```